**Q: Which version of the Anthropic C# SDK do I need for `code_execution_20260120`?**

That would be 12.30.0. The Anthropic C# SDK added support for the new `code_execution_20260120` tool in version 12.30.0, which was released on 2026-06-18. The date inside the tool's identifier is easy to misread as the SDK release date, but it isn't one: the C# releases from January 2026 (12.1.0 through 12.3.0) came months before the tool was supported. If your project is pinned to 12.29.0 (2026-06-09) or anything older, it predates this addition, so update the Anthropic package to 12.30.0 or later before you use the tool.